The tool-search request shape is what sessions in Claude Desktop on 3P (third-party deployments) add to their requests when MCP tool search is on. MCP tool search loads MCP tool schemas on demand, and its request shape has three parts that reach the LLM gateway: the value `tool-search-tool-2025-10-19` in the `anthropic-beta` header, deferred tool loading, and `tool_reference` content blocks.